On Monday morning a solo developer restarts her issue-tracker bot, and it quits at once with a complaint about the file that holds its saved tokens. She wonders why it does not simply ignore the bad file and carry on. The bot is the Linear × Claude Managed Agents bridge from anthropics/claude-quickstarts, which relays Linear @mentions to a Claude agent, and the error reads:

```
FATAL: … .linear-tokens.json is not valid
```

The token file is corrupt, and the refusal to start is deliberate: reading the file as empty would let any Linear workspace install the bridge.

She has two ways out. She can repair the JSON in `.linear-tokens.json`, or she can delete the file and reinstall the app by visiting `/oauth/authorize` on the bridge.